A software consultancy has two kinds of in-house Claude plugins. Five developers maintain the important ones together in Git, while project managers occasionally produce throwaway helpers that never see a repository. The Owner wonders whether everyone must follow one process. They don't have to. On Claude Team and Enterprise plans with Cowork and Skills enabled, a marketplace you create receives plugins in one of two ways. Manual upload means adding individual plugin ZIP files through the admin UI, which suits quick iteration, one-off tools, and teams without plugins in Git. Repository syncing connects a private GitHub or GitLab repository that Claude syncs from, which suits multiple developers and version-controlled updates. Both can run in parallel, so the consultancy keeps a GitHub-synced marketplace for core plugins and a separate manual marketplace for ad-hoc tools.